A high school teacher who drafts lesson plans with Claude starts to wonder how Anthropic could learn what people use its products for without reading chats like hers. She assumes the company must choose between knowing nothing and looking at everything.

Clio is the Anthropic system built to avoid that choice. It performs aggregated, privacy-preserving data analysis, meaning it studies usage across many people together. Through Clio, Anthropic can understand important trends and behaviors in how its products are used without compromising individual privacy or customer confidentiality. In research and aggregate usage analysis, the teacher's lesson planning could surface only as part of a general pattern, with private details omitted.

One exception applies. Anthropic runs a different version of Clio to improve its safety systems, and those results can be linked back to individual accounts, with viewing limited to a small number of authorized staff.